**Q: Claude Desktop at work won't start a chat, and I see a "Configuration sync issue" banner. I'm not technical. What should I do?**

Contact your administrator, and use "Copy report for IT" on the banner if it is offered. In third-party (3P) deployments, Claude Desktop v4.29.0 (2026-10-27) changed Chat, Cowork and Code sessions to no longer start while Claude's provider connection settings are missing, invalid or not yet fetched from your organization's server. Claude says so at once.

That release also improved the "Configuration sync issue" banner for one case: a configuration was fetched, but it holds no connection settings that Claude can use. For that case, the banner began telling users to contact their administrator and gained "Copy report for IT".